**My agent consults reference notes in a `read_only` memory store, and I want them unchanged on disk too. How do I lock that down in a self-hosted Claude Managed Agents sandbox?**

Remove the agent's ways of writing to the filesystem. `read_only` access in Managed Agents (beta) stops uploads and makes the worker's `write` and `edit` tools refuse to write under the store's directory, but it doesn't cover every route to the local copy under `/mnt/memory/`.

Two changes close the remaining routes:

1. Disable the `bash` tool for that agent, because shell commands can alter the local files.
2. Give the agent no custom tools or MCP servers that write to the sandbox's filesystem. Those served from the sandbox run with the worker's permissions.

You need both, since either route alone can change a file.